`allow_package_managers` is an optional field in the `networking` block of a Claude Managed Agents environment that uses `limited` (deny-by-default) networking. Its default is `false`. Setting it to `true` permits package registries such as PyPI and npm.

```json
{
  "networking": {
    "type": "limited",
    "allow_package_managers": true
  }
}
```

This JSON block keeps the deny-by-default policy while opening access to those registries.